An engineering manager reviewing agent costs sees that one long-running assistant gets expensive whenever it changes models. Her developer had it alternate between `claude-sonnet-5` and `claude-opus-5` every few messages, hoping to save money.

The Claude Agent SDK allows this switch in sessions started with streaming input, through `setModel()` in TypeScript or `set_model()` in Python, but it has a cost. Each model has its own prompt cache, so what was cached for one model does not serve another. After a mid-session switch, the next request recomputes the full conversation uncached, at the new model's rates. A switch late in a long conversation therefore reprocesses far more than one made early. Her developer can switch less often, switch near the start, or choose one model up front with the `model` option.